When a climbing gym's booking assistant fails, its developer lines up timestamps by eye. One window shows the Claude request and another shows logs from the gym's own tool server, which speaks MCP (Model Context Protocol). Matching a log line to the exact call is guesswork.

API tracing supplied the link on December 15, 2026. It began creating one MCP client span, a trace record of a single operation, for each request or notification that the Claude API sends to an MCP server. Examples were `initialize`, `tools/list`, and `tools/call`. This applied on the Messages API and in Claude Managed Agents sessions.

The `traceparent` value that the server received referenced that span. By recording `traceparent` with each incoming call, the gym's server ties its log entry to the specific `tools/call` span, and timestamp matching is no longer needed.